The beehiiv connector for Claude lists tools for posts, post templates and pages in a connected beehiiv workspace. Its post tools include `duplicate_post`, `edit_post` and `edit_post_content`. A matching trio exists for templates: `duplicate_post_template`, `edit_post_template` and `edit_post_template_content`. Pages are covered by `edit_page`. All seven names are shown among the tools on the connector's page in the Claude marketplace on claude.com.